`consumer.md` is the intake template for consumer matters in the Claude for Law School Clinics plugin, part of Anthropic's claude-for-legal repository, and it is used with the `/client-intake` skill. Its coverage runs to five topics: debt type, who is contacting the client, documentation, whether anything has been filed against the client, and timeline.